Felix is a student building an agent that grades spreadsheets on a virtual desktop. Failed clicks have never halted his program, so he is surprised when one run stops with a traceback. He considers catching the exception and retrying until it passes.

The exception is a `ToolsetUsageError`, from the beta computer toolset (`computer_toolset_20260801`) in the Anthropic Python SDK. It signals a mistake in his code or options, and it propagates and stops the run. The remedy is to correct his `BetaAbstractComputerToolset20260801` subclass or the options he passes to it.

`ToolError`, from `anthropic.tools`, plays a different role. A tool raises it to report a failed action; its text goes to the model and the run continues, which is what Felix had seen with the failed clicks. `ToolsetUsageError` is addressed to the developer.